**The `export ANTHROPIC_AUTH_TOKEN` command as a token refresh**

The `export` command below puts an admin access token into `ANTHROPIC_AUTH_TOKEN` for the Admin API calls made while configuring Enterprise Frontier Safeguards (EFS, beta) storage for Claude on Google Cloud. Because that token is short-lived, the same line doubles as the refresh step: rerun it whenever a call responds with a 401 error.

```bash
export ANTHROPIC_AUTH_TOKEN=$(ant auth print-credentials \
  --profile admin --access-token)
```